`LoggingMessageNotificationParams` is the type of the object that a logging callback receives in a client built with the Python SDK for the Model Context Protocol (MCP). Its `data` attribute holds the log message sent by the server. The callback itself is an async function, and it is provided when the client session is created. This version prints each message:

```python
async def logging_callback(params: LoggingMessageNotificationParams):
    print(params.data)
```